**Q: Which field separates "done" from "stopped early" when there's nothing left to resume?**

That field is `stop_reason`. In Resumable Messages (beta header `resumption-2026-10-08`), the lack of an `available` token in `stop_details` tells you only to stop resuming. It doesn't tell you why the response ended.

A value such as `end_turn` means that the turn is over. These six values each need the handling defined for that stop reason:

- `max_tokens`
- `server_timeout`
- `pause_turn`
- `model_context_window_exceeded`
- `tool_use`
- `refusal`

Note that `max_tokens`, `server_timeout` and `pause_turn` are also the stops where a token can appear, so test for the token first and branch on `stop_reason` second. At `refusal`, don't run any tool calls in the response.